RPM, ITPM, and OTPM are the units of the Claude Messages API's rate limits. They stand for requests per minute, input tokens per minute, and output tokens per minute, and they are set for each model class. Going over any one of the three results in a 429 error that describes which rate limit was exceeded. If that response carries a `retry-after` header, the client should wait the stated number of seconds and only then retry.